# What a verdict contains in Claude Approvals

Claude Approvals reads a policy file, `.claude/approvals.yml`, to decide who has to approve a pull request and when Claude may approve it. Each rule matches changed files through `paths`, and its `verdict` map states what those files need. The result shows up as the **Claude Approvals** check on the pull request.

## Claude's part

The `claude` field takes one of three values:

- `approves` allows Claude to post an approving review after the check passes. This happens only if every rule that applies says `approves` and every changed file is covered.
- `comments` has Claude withhold its approval.
- `blocks` fails the check. A verdict with `blocks` has no `seats` key.

## The accounts required

`seats` is the number of accounts that the rule requires, and the author of the pull request can fill one of them. The simple form is a number from `0` to `16`. The longer form is a list of up to eight sets, where each set has a `count` from `1` to `16` and a `from` list that names the accounts that count. Writing `seats: 2` is the same as writing `seats: [{ count: 2, from: humans }]`. All sets have to reach their counts, and a single person can count in more than one.

## How long results last

`max_age` limits how long an evaluation's results count. Its value is a whole number followed by `s`, `m`, `h`, or `d`, between `1m` and `83d`. When the time has passed, the check fails with the title **Results are older than the policy allows**.

```yaml
# in .claude/approvals.yml, under rules
  - purpose: "Infrastructure changes take two people."
    paths: ["infra/**"]
    verdict: { claude: comments, seats: 2, max_age: 7d }
```